According to the `audit-xls` skill in the earnings-reviewer plugin of Anthropic's anthropics/financial-services repository, the loop interest → debt balance → cash → interest is a common intentional circular reference in LBO (leveraged buyout) and 3-statement models. At model scope the skill has Claude treat circularity in two ways. If it is intentional, Claude is to verify that an iteration toggle exists and works. If it is unintentional, Claude is to trace the loop and flag how to break it.